**Q: My endpoint is a score measured at several visits, and some people will drop out. I believe Anthropic's clinical-trial-protocol skill has an option that avoids filling in the gaps. True?**

True. For missing data handling (protocol Section 9.4.10), the skill in the anthropics/healthcare repository offers MMRM, the Mixed Model for Repeated Measures, as one primary approach. It suits continuous endpoints with multiple timepoints and includes all data without imputation, so no substitute values are filled in. MMRM does assume that data are missing at random (MAR).

It is one option among those listed. The skill has the primary approach chosen according to the endpoint and design, and the protocol must justify the method from the expected patterns of missingness and the literature.